The repository-specific rules in REVIEW.md of anthropic-sdk-typescript flag two code patterns as Important. One is a non-null `!` on `Map.get()` in `src/` or `packages/*/src/`, where the code should handle the missing key instead. The other is `constructor.name` of an SDK class used in a header, log or error, and the stated reason is that bundlers rename classes.